`ant beta:sessions:events send` posts an event to an existing Claude Managed Agents session from Anthropic's `ant` CLI. The `--session-id` flag selects the session, and `--event` carries the event itself. For a user message, the event has `type: user.message` and a `content` list containing a block with `type: text` and the message in `text`. Below, `SID` is a shell variable holding the session's ID.

```sh
ant beta:sessions:events send --session-id "$SID" \
  --event '{type: user.message, content: [{type: text, text: "Summarize X"}]}'
```